**The database in self-hosted Claude Managed Agents**

Your database is where the self-hosted Claude Managed Agents server stores data such as agents, sessions, and session history. You run this database yourself, alongside the server and the sandboxes. The default configuration has no database. In that case the server holds the same data in memory, and restarting the server erases it.